**Q: What setup do I need so `claude-mythos-preview` can orchestrate my tools from a script rather than one call at a time?**

Send Messages API requests on the Claude API and include the code execution tool at version `code_execution_20260120` or later. The feature is programmatic tool calling, in which Claude writes code that calls your tools inside a code execution container, and the Claude API is the only platform that lists Claude Mythos Preview for it. Claude Models on Google Cloud (Anthropic managed) and Microsoft Foundry (hosted on Anthropic) list Mythos 5.2, 5.1, and 5 but not Preview. Claude Platform on AWS lists no Mythos model, and Managed Agents doesn't offer the feature.